Last week Kenji asked Claude Code for a very short review and typed `/code-review --max-findings 3`. Today, on a much bigger branch, a plain `/code-review` again gives him no more than three findings, and he can't see why.

The cap he set is still in force. Later `/code-review` runs reuse the `--max-findings` value you typed, which sets how many findings a review reports, until you reset it. To return to the review's usual limit, Kenji runs:

```text
/code-review --max-findings default
```

Scripts are treated differently. A value passed in a non-interactive `-p` run isn't remembered, so an automated job that passes `--max-findings all` to lift the limit doesn't change what Kenji's later reviews reuse. The `--max-findings` flag requires Claude Code v2.1.288 or later.